**Did Anthropic take the connect token?**

Whether Anthropic took an MCP tunnel's connect token can be read from one log in the Claude Enterprise tunnel stack. The stack has several components, including the setup component, the tunnel client and its own proxy, `mcp-proxy`. The evidence sits in the tunnel client's log. Anyone verifying a tunnel that now reaches Anthropic by way of an HTTP forward proxy should open that log, on Helm or on Docker Compose, and look for the words `relay authenticated`, which mean the token was accepted.